Dynamic workflows in Claude Code were used by early access users and teams inside Anthropic for codebase-wide bug hunts, profiler-guided optimization audits, and security audits, according to Anthropic. In these runs Claude searches a service or repo in parallel and then runs independent verification on every finding, so that the report surfaces real issues. Anthropic adds that the same shape works for hardening passes, which cover auth checks, input validation, and unsafe patterns across an entire codebase.